The environment key is used in two places by a TypeScript worker that serves a self-hosted Claude Managed Agents environment around the clock. It first authenticates the SDK client through `new Anthropic({ authToken: environmentKey })`. It is then supplied again among the five worker options, which are `client`, `environmentId`, `environmentKey`, `workdir` and `signal`.

```typescript
const client = new Anthropic({ authToken: environmentKey });

await new EnvironmentWorker({
  client,
  environmentId,
  environmentKey,
  workdir: "/workspace",
  signal: ctrl.signal
}).run();
```

Here `ctrl` is an `AbortController`. The class taking these options is `EnvironmentWorker`, a beta helper imported from `@anthropic-ai/sdk/helpers/beta/environments`.